**Q: When does a plugin submitted to the Claude directory first get checked?**

The first check happens as soon as you submit. The directory submission portal, Anthropic's developer portal for getting plugins into the Claude directory, auto-validates plugins: each submission is checked and safety-scanned at the moment of submission. Anthropic's stated purpose is that developers catch issues early.

This applies to both submission paths, whether you point to a remote MCP server as a single MCP connector or submit a GitHub repo as a plugin bundle. Anthropic described the feature when it announced the portal on September 25, 2026.